**Q: I marked a customer back when we only had Anthropic's ZDR terms. How do I get them onto EFS?**

A customer marked under only the zero data retention (ZDR) terms has to be marked again for Enterprise Frontier Safeguards (EFS) on Claude Platform. Work in this order:

1. Complete your organization's setup, including the EFS terms.
2. Get your Anthropic account team to confirm that you can mark this customer for EFS, and wait for the answer, since the steps below end their ZDR.
3. Pause the customer's ZDR requests or move them to 30-day retention.
4. Remove the existing mark.
5. Mark the customer again.
6. Check their status, and hold their requests out of any workspace with EFS on until Anthropic approves the user profile.